**How to investigate a bug with Claude and the Fullstory connector**

These steps follow the workflow described in the Claude marketplace listing for Fullstory, a connector that gives Claude access to a user's Fullstory behavioral data and session replays.

1. **Ask the question.** How to reproduce a bug is one of the listing's sample questions, alongside where checkout is leaking and why a metric moved. Claude responds by discovering the product's pages and elements, computing the metric or funnel, and opening the sessions behind the drop.
2. **Map the session.** Claude starts with a compact timeline.
3. **Zoom to the moment.** From the timeline, Claude jumps to the timestamp where things broke and pulls the screenshot, the DOM and a before/after screen diff. The listing says this order of work keeps context light.
4. **Widen the view.** Sessions load as compact structured data, which according to the listing lets Claude read dozens of replays in 1 run and surface why users gave up.
5. **Check the work.** All answers link to Fullstory, and the listing says verification takes 1 click.

For recurring use, the listing suggests a scheduled task called "bug scoping." In that job Claude opens the session behind a new ticket, diffs the screen as it was when it broke, and counts the other users who hit the bug.